**What removal means for different resources in the compliance activity feed**

The Claude Compliance API lists an organization's activities at `GET /v1/compliance/activities`. Several of its activity types describe something being removed, and they differ in how much disappears.

Redaction is the narrowest case. `platform_memory_version_redacted` concerns one historical version of an agent memory document. The stored content of that version is scrubbed, while the history still shows that the version existed.

Other removals take dependent data with them. A call to `DELETE /v1/messages/batches/{message_batch_id}` deletes a Message Batch and its results together, and the feed reports it as `platform_message_batch_deleted`. Vaults behave similarly. These workspace-scoped containers hold the credentials that agents use to reach external tools, and permanently deleting one (`platform_vault_deleted`) deletes the credentials inside it. Archiving one (`platform_vault_archived`) archives those credentials. A single credential has its own pair of types, `platform_vault_credential_archived` and `platform_vault_credential_deleted`.

The Skills API is tracked by version. `DELETE /v1/skills/{skill_id}/versions/{version}` leads to `platform_skill_version_deleted`. The earlier life of that version can be traced through `platform_skill_version_created`, logged for `POST /v1/skills/{skill_id}/versions`, and through `platform_skill_version_content_downloaded`, logged when its content was downloaded through the Skills API.

For user profiles, deletion appears as `platform_user_profile_deleted`. It is distinct from `platform_user_profile_google_managed_data_controls_updated`, which says that the profile's Google-managed data controls were updated.

Each of these names is a valid value for the `activity_types[]` filter:

```http
GET /v1/compliance/activities?activity_types[]=platform_memory_version_redacted&activity_types[]=platform_message_batch_deleted&activity_types[]=platform_vault_deleted
```